**Q: First week administering Claude Enterprise. Is an Enterprise Admin API key an all-access pass, or can it be narrowed down?**

It can be narrowed down. An Enterprise Admin API key holds scopes, which are named permissions such as `read:members` or `write:plugins`, and each scope sets what the key may do on one API or group of endpoints. Scopes exist for four areas of the Admin API (user management, project tags, the IP allowlist, and Claude Academy enrollments) and for the Plugins, Connectors, Claude Tag, Claude Code Managed Settings, Spend Limits, analytics, and Compliance APIs.

The choices available depend on who creates the key. Only the primary owner can pick from the whole list. An organization owner is limited to Compliance API scopes on a key for their own organization.